# Prompt critique: routing subagent questions to the advisor

A draft system prompt for a Claude Managed Agents (beta) agent contains these lines:

```text
Tell each subagent to check its design with the advisor before finishing.
If you need more from the advisor, find it with list_agents and message it.
```

The agent uses the `multiagent_20261001` type with `advisor` enabled. An advisor is a model that the session's primary thread asks for strategic guidance mid-turn, and subagents are the agents that the primary thread delegates tasks to. Neither line can be followed.

**First line.** Consultation is reserved for the primary thread. A subagent has no route to the advisor, whatever instructions it is given.

**Second line.** `list_agents` and `send_to_agent` operate on subagents, and the advisor isn't one. It is absent from the `list_agents` output. `send_to_agent` carries a follow-up message to a subagent and has no way to deliver one to the advisor.

**A version that works.** Put the consultation in the primary thread, after the subagents report:

```text
Have subagents report their designs to you. Once you have read the reports,
consult the advisor before you approve a design.
```

This ordering fits how a consultation is fed. Every time, the advisor is sent the primary thread's conversation up to that point, so what the primary thread has discussed is what the advisor sees. The same mechanism sets the cost: a consultation near the end of a long session takes more input tokens than one near the start. Prompt caching for the advisor happens automatically, and no setting controls it.

Advisor models are not available on Amazon Bedrock, so the prompt applies only on the Claude API, Claude Platform on AWS and Claude Models on Google Cloud (Anthropic managed).